Member sync scripts copy members and their roles into a Claude Console organization from another system, such as an identity provider or an HR system. If such a script calls the Admin API with a credential that can manage admins, it is able to remove the organization's admins or take away their admin role. Check how the script treats admins whenever its credential has that ability.